One secret, supplied twice: that is how a self-hosted worker for Claude Managed Agents is authenticated with an environment key, the `sk-ant-oat01-...` credential for one environment's work queue. First, the SDK client is constructed with the key as its auth token. Second, the worker object that polls for work and executes tools is handed the key as well. In Python the two parameter names are `auth_token=` on the client and `environment_key=` on `EnvironmentWorker`. TypeScript spells them `authToken` and `environmentKey`. Both take the value held in `ANTHROPIC_ENVIRONMENT_KEY`.